**Questions and answers about Zoom Agentic Search for Claude**

*How does a user phrase a request?*
In plain language. A user of Zoom Agentic Search asks a natural-language question and gets back a synthesized response. That response is drawn from the user's meetings, notes, chat threads and documents.

*What sort of information is it meant to turn up?*
Its Claude Marketplace listing names decisions and action items, along with other work context. The listing says the product can find these even when they are buried deep in meetings, chats and documents. A person trying to recall what a team decided, or which follow-up tasks came out of a discussion, is asking for this kind of information.

*What do the responses rely on?*
They rely on Zoom's unified context layer, according to the listing. In its words, Zoom Agentic Search for Claude "gives you grounded, permission-aware responses using Zoom's unified context layer."

*Where is it sold?*
The Claude Marketplace is where Zoom Agentic Search is available.

*Can an organization's current arrangement with Anthropic go toward it?*
Yes, if that arrangement is an existing Anthropic commitment. Organizations that have one can apply it to buying Zoom Agentic Search, and the listing directs them to contact the team to find the right path.